**A data notebook service that writes none of the prompts**

"We only forward what users send," says the engineer behind a hosted data notebook service. One feature lets subscribers send text to Claude through the service's account and read the response. Another lets them write instructions for their own automated helpers. The engineer is unsure how either is classified, since the company authors no prompts.

Claude Platform labels offerings promptable or non-promptable by what end customers can do, and both features are typical promptable offerings. The first is a model gateway or resold API access: end customers send their own prompts and get Claude's responses, passed through. The second is an agent or app builder: end customers write instructions for agents of their own and get back whatever those agents produce.

In each case the subscriber controls the prompt or instructions, so the service classifies both features as promptable.